**Q: I believe cash-flow-snapshot also gives you a spreadsheet, not only a chat message. True?**

That's true. Besides the chat summary, the worked example of the cash-flow-snapshot skill in Anthropic's Small Business plugin outputs an XLSX workbook, the Excel spreadsheet format. The file name carries a date, and in the sample it is `cash-flow-snapshot-2026-04-23.xlsx`, matching the Apr 23, 2026 start of the example's forecast range. The workbook contains three sheets, named Summary, Detail and Risks.